Claude Managed Agents (beta) supports these models from the Fable, Mythos, and Opus families:

* **Fable:** `claude-fable-5-2`, `claude-fable-5-1`, `claude-fable-5`
* **Mythos:** `claude-mythos-5-2`, `claude-mythos-5-1`, `claude-mythos-5`, `claude-mythos-preview`
* **Opus:** `claude-opus-5-6`, `claude-opus-5-5`, `claude-opus-5`, `claude-opus-4-8`, `claude-opus-4-7`, `claude-opus-4-6`, `claude-opus-4-5-20251101`

You set the model on the agent, not on the environment that decides where tools run. Sonnet and Haiku models are supported too.